**A strict enum that rejects whole batches**

A fintech startup's importer maps the app behind each Claude conversation to a closed enum and throws on anything else, discarding the batch.

The field is `product_surface` on local sessions, the conversations on users' machines that the Compliance API lists for Claude Enterprise organizations. It is a string, or `null` when the product was not recorded. The values are:

```text
cowork
claude_code
claude_science
claude_in_chrome
office_agents/excel
office_agents/powerpoint
office_agents/word
office_agents/outlook
office_agents/google_docs
office_agents/google_sheets
office_agents/google_slides
office_agents
```

`claude_in_chrome` refers to the built-in chat of the Claude in Chrome extension. Because new product surfaces ship over time, the importer should store unrecognized values as they arrive and ignore any fields it does not expect. It also needs to accept `null`.